**`slack_channel_id` and `slack_workspace_id` as query parameters**

`slack_channel_id`, used as a query parameter of the Claude Tag API (beta, Claude Enterprise only), expects Slack's own channel ID, which begins with `C` or `G`. `slack_workspace_id` in the same position expects Slack's own workspace ID, beginning with `T`, or `E` for an Enterprise Grid. Slack's API calls a workspace a team, so the `T` value is the team ID. An ID issued by the Claude Tag API, prefixed `slch_` or `slws_`, starts with the wrong letter for these parameters and produces `400`.